**Don't I need the full sample navigation in place before I can check that audio, video and events work in my React Native Zoom Video SDK app?**

No, not according to the event handling example in the partner-built Zoom plugin from Anthropic's knowledge-work-plugins GitHub repository. It recommends a minimal custom UI made of one session screen, and says this "gives fast validation of core media and event paths without relying on sample navigation complexity." The screen holds join and leave actions, mute and video controls, a camera switch and speaker toggle, remote participant video tiles, and a timestamped event log panel. The example describes that screen as a production-like test surface.